Take v3 of a hillclimb run. Its difference from v2 comes out of `change.patch`, whereas its difference from the baseline is recomputed from snapshots. The hillclimb/v2 `state.json` keeps the first comparison in an array called `incremental` and the second in one called `cumulative`. Each element has two strings:

```ts
{ rel_path: string, unified_diff: string }
```

Together the arrays form the optional `diffs` object of a `Variant`, the record for one compared version in the eval report.